**I run development at a small nonprofit and heard someone at the Epilepsy Foundation drafted a grant in one day with Claude. My understanding is that he thinks the whole organization could benefit from the same thing, not just him. Did I get that correct?**

Yes, with one condition. David-Alexandre Jost, the Epilepsy Foundation's Chief Technology and Innovations Officer, wrote the AWS Imagine grant submission in a single day with Claude, which after about six months of his daily use already had context on how he works around Sage, the Foundation's Claude-powered epilepsy assistant. He told Anthropic in a Q&A: "The same context that helped me write one grant in a day can help across the organization once people know how to use it." The condition is that colleagues learn to use that context first.